**CAIS and iCapital connectors**

CAIS and iCapital both bring alternative investments into Claude for Financial Advisors, Anthropic's suite for advisors. The CAIS connector opens CAIS's alternative investment platform, so advisors can query fund data, review manager and fund performance, and see a client's public and private holdings together. The iCapital connector brings in a client's alternative investment holdings, letting advisors view NAV (net asset value), commitments, unfunded capital, recent capital activity and performance.